**Q: I'm new to the Anthropic Go SDK. I've found the Bedrock memory store calls, but where do I work with the individual memories inside a store?**

Use the beta service `client.Beta.Bedrock.MemoryStores.Memories` in anthropic-sdk-go. It sits one level below `client.Beta.Bedrock.MemoryStores`, which handles the stores themselves. The `Memories` service has five methods:

- `New` creates a memory in a store.
- `Get` retrieves one memory.
- `Update` changes an existing memory.
- `List` returns the memories of a store.
- `Delete` removes a memory.

All five call endpoints at or below `/v1/memory_stores/{memory_store_id}/memories`. Each method takes a `context.Context`, a string ID and its own params struct, such as `anthropic.BetaBedrockMemoryStoreMemoryNewParams` for `New`. `Archive` is available on the parent `MemoryStores` service for whole stores, and it is not among the methods for individual memories.